A freelance bookkeeper's nephew has offered to set up her PC so that Claude can help with desktop chores. Before he visits, he wants to know what has to be in place on the machine first.

Windows-MCP, the plugin he plans to use, has two minimum requirements. The first is Python 3.13+, meaning version 3.13 or later, so an older Python installation falls short. The second is the UV package manager, a tool for installing software packages. The Windows-MCP listing in the Claude marketplace gives this command for installing UV:

```
curl -LsSf https://astral.sh/uv/install.sh | sh
```

He checks the Python version on her computer and confirms that UV is installed, since Windows-MCP lists both as the minimum needed.